**`CLAUDE_CODE_DISABLE_IN_PROCESS_SHELL_READS` in Claude Code**

`CLAUDE_CODE_DISABLE_IN_PROCESS_SHELL_READS` is an environment variable for Claude Code on Windows. Setting it to `1` makes read-only Bash commands run in Git Bash. It matters because Claude Code can handle some read-only commands on Windows internally: a command such as `cat notes.txt | grep TODO` can run inside Claude Code without starting the programs it names. Set the variable when your security or audit tools need those commands to run in Git Bash.